**Tracing built into the C# client for Google Cloud**

Developers who trace a C# application with OpenTelemetry, the open telemetry standard, gained spans (records of traced operations) from the Anthropic C# SDK's Google Cloud package on 2026-10-14. The support was native to the client, and it could be switched off with `OpenTelemetry = false` or `ANTHROPIC_OPEN_TELEMETRY=false`. This capability was the client feature delivered in version 0.2.0 of Anthropic.GoogleCloud.